**`ServiceAccounts.Workspaces.List` and `.Add` (Anthropic Go SDK)**

`client.Organization.ServiceAccounts.Workspaces.List` in the Anthropic Go SDK takes a service account ID and an `anthropic.OrganizationServiceAccountWorkspaceListParams` query. It calls GET /v1/organizations/service_accounts/{service_account_id}/workspaces and returns `*pagination.PageCursor[anthropic.ServiceAccountWorkspaceMember]`. `client.Organization.ServiceAccounts.Workspaces.Add` takes that ID plus an `anthropic.OrganizationServiceAccountWorkspaceAddParams` body, uses POST on the same path, and returns `*anthropic.ServiceAccountWorkspaceMember`.

```go
client.Organization.ServiceAccounts.Workspaces.List(ctx context.Context, serviceAccountID string, query anthropic.OrganizationServiceAccountWorkspaceListParams) (*pagination.PageCursor[anthropic.ServiceAccountWorkspaceMember], error)
client.Organization.ServiceAccounts.Workspaces.Add(ctx context.Context, serviceAccountID string, body anthropic.OrganizationServiceAccountWorkspaceAddParams) (*anthropic.ServiceAccountWorkspaceMember, error)
```